**Why "zero entries" is the wrong assertion**

Demanding that the Claude API report no transformations at all seems like the safest test for preserved thinking, yet it produces false failures. After a model switch, `input_transformations` (returned with the `thinking-binding-controls-2026-08-01` beta header) is expected to contain entries with `model_binding_mismatch` or `organization_binding_mismatch`, and those don't point to a bug in your code. Narrow the assertion to the one reason that shows the content before a thinking block changed, which is `prefix_binding_mismatch`.